A family's accounts include one where the adult daughter can act for her father but owns nothing. The advisor preparing their review needs to see who owns what and who merely has authority.

Anthropic's Claude for Financial Advisors plugin addresses this in its rules for reading Schwab, a custodian. They tell Claude to find a household's accounts with `schwab-as-list-account-owners`, searching by each household member's name. That tool gives each person's `role` on the account, which tells an owner apart from someone who only has authority over it. Claude is to return each account holder with the role Schwab gives.

A second tool, `schwab-as-list-accounts`, also takes a name, but it returns no role. It could not separate the daughter's position from her father's, so it is not the tool for this search.